# What MCP's Feature Deprecation Policy Left Unsettled

SEP-2596, titled Specification Feature Lifecycle and Deprecation Policy, is a Process SEP for the Model Context Protocol (MCP). Created on 2026-04-17 and now Final, it gives each specification feature one of three states (Active, Deprecated, Removed) and requires at least twelve months between deprecation and removal. As a Final SEP it records the design as accepted; the current specification and its changelog are authoritative for later changes.

Four questions stayed open when it was accepted.

**How long a revision is supported.** The policy governs features inside a revision of the specification. It does not say how long SDKs ranked Tier 1 under SEP-1730, the SDK tiering system, must support a whole revision. That rule was assigned to an amendment of SEP-1730, to be pursued alongside SEP-2596. The answer matters because it decides whether the deprecation window can be observed in practice.

**Where adoption data comes from.** A feature may be deprecated for "negligible adoption", yet the project had no shared telemetry. Until a telemetry source exists, the criterion rests on SDK maintainers attesting to it.

**Whether features have maturity tiers.** Every Active feature gets the same twelve-month floor. An Experimental tier with a shorter or zero window was deferred to a follow-up SEP.

**Whether deprecation shows up on the wire.** No protocol-level signal was defined. A `_meta` deprecation field on responses, comparable to the Kubernetes `Warning` header, was offered only as an example. Adding one would be a Standards Track change, which falls outside what a Process SEP covers.